Memory is a client-side tool that Anthropic defines for the Claude API, and its purpose is saving context across sessions. Claude uses it by reading from and writing to a `/memories` directory. The storage backend behind that directory is implemented by the developer, in line with how client-side tools work: Anthropic sets the name, schema and usage pattern, and the developer's code executes the calls.